A makerspace's equipment assistant looks at photos of 3D prints, calls tools to check material specs, and reuses a long cached handbook prompt. Its developer wants to run a month of backlog photos at half price and worries that a bulk mode would accept plain text only.

The Message Batches API supports most Messages API features, including vision, tools and caching, so the photos, tool definitions and cached handbook can all stay. What needs checking is a short list of exclusions. A batch request can't set any of these:

- `stream`
- `speed`
- `fallbacks`
- `max_tokens: 0`

Async tools are also unavailable in a batch, meaning the wait tool and `status` on a `tool_result`. If the live assistant relies on either while slow machine checks finish, that part has to be left out of the batched requests before they go to `POST /v1/messages/batches`.